A meal-kit company's engineer parses the log's signed statement into three values, then glues them back together to check the signature. He wonders whether this shortcut will keep working.

It is fragile. In the Access Transparency transparency log (beta), read through the Claude Platform Compliance API, a checkpoint's signature covers the note body: every byte ahead of the blank line, with the body's trailing newline included. The body starts with the origin, tree size and root hash, but a checkpoint can carry additional lines after the root hash, and those are signed too. A body rebuilt from three values would drop them. Slicing the original bytes avoids this, as in Python:

```python
body = checkpoint_bytes.split(b"\n\n", 1)[0] + b"\n"
```

The verifier checks the signature over `body`, and when interpreting the contents it ignores any extra lines that it does not understand.